**A per-request search switch and prompt cache reuse**

Picture a research assistant on the Claude API that offers live lookups on some turns and withholds them on others. Each flip of that setting invalidates two levels of the prompt cache: the cached system prompt and the cached messages. The tool responsible is web search, whose enabling or disabling invalidates the system and messages caches. Leaving it in one state for the whole conversation avoids that invalidation. There is a further risk on models with preserved thinking, where introducing web search can produce a 400 error if later thinking blocks are sent back. Changing tools by appending a message avoids that error.